**Directory sync is off, yet the control passes**

An organization has directory sync (SCIM) set to Off while the recommended value is On, and the Security posture page still says Passed. That happens when someone has accepted the risk and the acceptance is in effect. The Claude Compliance API names this case `failed_check_accepted_risk`:

```json
{
  "id": "directory_sync_enabled",
  "status": "failed_check_accepted_risk",
  "rating": "passed",
  "current_value": "Off",
  "desired_state": "On"
}
```

The full entry also carries the attestation object. No kind other than an accepted risk is ever shown on automatic controls, and even that one is replaced by `null` while the check passes on the accepted value.